Two things set Claude Code versions older than v2.1.285 apart when an organization's managed settings couldn't be read. First, the startup exit was limited to sessions signed in with claude.ai or Claude Console credentials. Second, a read denied by the operating system, such as on a root-only file, counted as a trigger, which it no longer does from v2.1.285 on. The message those older versions exited with was `Unable to read managed policy settings.`